**Checking that generated Python is well formed**

Dmitri, a lab researcher, asks Claude through the Claude API for Python functions that clean instrument readings. His way of testing the prompt is to save each response as a file and open it in his editor to look for red underlines. He wants a scripted check that gives each response a score.

Code-based grading, which verifies the syntax of generated code with ordinary code, includes a Python validator for this. `validate_python` parses the stripped output to an abstract syntax tree, Python's structured representation of a program, using `ast.parse`. It returns 10 if parsing succeeds and 0 on `SyntaxError`:

```python
import ast

def validate_python(text):
    try:
        ast.parse(text.strip())
        return 10
    except SyntaxError:
        return 0
```

A 10 tells Dmitri that the response parses as Python. Whether the function cleans the readings as asked is a Task Following question for a model grader.